An IT lead at a small school runs a Zoom capture bot on an older Windows machine with a modest connection. She asks the developer whether picture quality can be traded for a lighter load.

It can. The Zoom plugin in Anthropic's knowledge-work-plugins repository explains in its Windows Meeting SDK raw video capture guide that higher resolutions give better quality but use more CPU and bandwidth. The setting is made with `setRawDataResolution()` on `videoHelper`, the `IZoomSDKVideoSource*` returned through `createRenderer()`. The options are 90P, 180P, 360P, 720P and 1080P, and the example picks `ZoomSDKResolution_720P`. Order matters, because the resolution must be set before subscribing to a user's stream.

```cpp
videoHelper->setRawDataResolution(ZoomSDKResolution_720P);
// Other options: ZoomSDKResolution_90P, 180P, 360P, 720P, 1080P

err = videoHelper->subscribe(userId, RAW_DATA_TYPE_VIDEO);
```